The **Use secret references from your self-hosted agent proxy** checkbox on the Claude Tag custom connector form has to be present and selected before you enter a secret reference, which is the id of an entry in a self-hosted Agent Proxy's secrets file. If you don't see the checkbox, don't type the reference into the value field, because the form saves it as the secret itself. Without permission to manage your whole organization, ask someone who has that permission to save the credential.